`callTool` is an application-written dispatcher for beta tool calls in the Anthropic Java SDK. It rejects any tool name other than `get_weather` with an `IllegalArgumentException`, parses the parameters into the tool class `GetWeather`, and runs that class's own `execute()` method. If parsing yields `null`, it returns a placeholder `Weather`, the result class whose constructor takes a temperature string:

```java
private static Object callTool(BetaToolUseBlock toolUseBlock) {
    if (!"get_weather".equals(toolUseBlock.name())) {
        throw new IllegalArgumentException("Unknown tool: " + toolUseBlock.name());
    }

    GetWeather tool = toolUseBlock.input(GetWeather.class);
    return tool != null ? tool.execute() : new Weather("unknown");
}
```